**I assumed Inference hooks was just a toggle in claude.ai and Anthropic does the scanning. Do we really need a server?**

Yes. The claude.ai settings connect Inference hooks, a Claude Enterprise feature, to an AI security server that your organization chooses, and the allow or deny verdicts come from that server. Building one involves three pieces of work:

- Implement the request and verdict schemas, so the server can read each request and answer with a valid verdict.
- Verify request signatures, which depend on your organization's signing secret.
- Handle the operational semantics. For example, sustained failures trip a circuit breaker that stops enforcement, and requests signed with the previous secret can briefly arrive after a rotation.

The endpoint must be a publicly routable `https://` URL on port 443, reachable without redirects or reverse tunnels.